"If you had to tell a jury why we win in two sentences, what are they?" Claude asks this to get the story behind a case, which is different from what the complaint says. It then records one paragraph for each side's theory, the helpful facts, the harmful facts the lawyer is worried about, and the most important legal issue. It also records the pivot fact, meaning the fact on which the case turns. This is Part B of the firm-associate path in the `/cold-start-interview` skill of Anthropic's claude-for-legal litigation-legal plugin.